# Decision guide: which failure ended the scheduled review?

The Claude Cookbook's scheduled repository reviewer runs on the Claude Agent SDK for Python. Its runner lives in a notebook and also ships next to it as `scheduled_review.py`, the script to deploy when the reviewer goes on a schedule. A failed run always exits non-zero and never prints its completion line, but there are two ways to get there.

| | A bound was exceeded | No terminal result arrived |
|---|---|---|
| Typical cause | the run passed `max_turns` or `max_budget_usd` | the CLI process was killed mid-run, or a connection never opened |
| What Python sees | `ResultError`, carrying the result's subtype | a different exception type |
| Caught by `except ResultError` | yes | no |
| Failure line printed | yes | no |
| Completion line printed | no | no |
| Exit status | non-zero | non-zero |

**When a failure line is present,** the run ended with a terminal error result. If a cap caused it, the subtype tells which: `error_max_turns` or `error_max_budget_usd`.

**When neither a failure line nor a completion line is present,** look for a killed process or a connection problem. That exception escapes the typed catch.

Each review run in the notebook wraps its call to the runner function `run_review` in this pattern, with the printed line reduced here to its marker:

```python
try:
    outcome = await run_review(
        repo=repo, label=label, prompt=prompt, schema=schema, max_turns=max_turns
    )
except ResultError:
    print("REVIEW-CYCLE-INCOMPLETE")
    raise
```

The bare `raise` stops execution before any success line. One notebook cell differs on purpose: the run that induces a failure catches `ResultError` without re-raising, because triggering the error is its whole job.